**Recording why a conversation closed**

Kwame operates a support agent written with the TypeScript Agent SDK. His dashboard shows when each conversation ended but gives no cause, and he has been inferring one from the last lines of his own logs.

A hook callback for the `SessionEnd` event gives the cause directly. It receives a `SessionEndHookInput`, which adds a `reason` field to the common hook fields. The type of `reason` is `ExitReason`, a string taken from the `EXIT_REASONS` array.

```typescript
type SessionEndHookInput = BaseHookInput & {
  hook_event_name: "SessionEnd";
  reason: ExitReason; // String from EXIT_REASONS array
};
```

`BaseHookInput` is the base type that all hook inputs extend, and it includes `session_id`, `transcript_path` and `cwd`. Kwame stores `reason` next to `session_id`. Since the values come from `EXIT_REASONS`, his dashboard can group ended sessions by that string.